One question and three offers come after a product metrics review is delivered. The question is whether some metric deserves a deeper look. The offers are a template so the review can be repeated, proposed experiments aimed at the areas of concern, and a specification for a dashboard to keep monitoring going. These instructions to Claude form the Follow Up step of metrics-review, a skill in Anthropic's Product Management plugin.